Anthropic's Enterprise AI Transformation Guide takes a position on when governance work should begin. In "Step 1: Lay the foundation," it states: "The earlier you prioritize governance and compliance, the more successful your AI transformation will be in the long-term." The statement follows the guide's description of an AI governance framework and its critical components of access controls, usage guidelines, quality standards, and compliance protocols.